**`MCP_WEBHOOK_PUBLIC_ADDRESS` (MCP Inspector web backend)**

`MCP_WEBHOOK_PUBLIC_ADDRESS` sets the public base URL of the MCP Inspector's Events webhook receiver, a `POST /webhooks/events` route on the web UI listener. Its default is `http://<bind host>:<CLIENT_PORT>/webhooks/events`, where `CLIENT_PORT` is the web UI port, and a remote server usually cannot reach that address. Point the variable at a tunnel or reverse proxy that you run. The Inspector appends `/webhooks/events` unless the value already ends in it.

```bash
MCP_WEBHOOK_PUBLIC_ADDRESS=https://tunnel.example.com mcp-inspector --web
```